Mireille maintains a web shop and keeps her team's shared tooling in a neighbouring folder. She gave Claude Code access to that folder, and Claude now opens and edits its files, yet most of the setup stored in the folder's `.claude/` directory seems to be ignored.

This is how additional directories work in Claude Code. An additional directory widens the area in which Claude may read and edit files. It is not promoted to a full configuration root, so most `.claude/` configuration inside it goes undiscovered. A few types load as exceptions, including skills, command files and subagents, and those exceptions cover directories added with the `--add-dir` flag at startup or the `/add-dir` command during a session.

```bash
claude --add-dir ../team-tooling
```

With that flag, Mireille gets file access plus the excepted types. She should not expect the folder's hooks or most of its settings keys to take effect.